A file named `key-policy.json` is ready on the laptop of a developer who builds a tide-and-surf forecast chatbot on the Claude API. All that remains on the AWS side is turning it into a real key, ideally without opening a browser.

For customer-managed encryption keys (CMEK) with AWS KMS, one AWS CLI command does it. He replaces `<REGION>` with the key's region, which can be any AWS commercial region, with `us-east-2` giving the lowest latency:

```bash
aws kms create-key \
  --region <REGION> \
  --description "Anthropic CMEK" \
  --key-usage ENCRYPT_DECRYPT \
  --policy file://key-policy.json
```

The `--policy` flag reads the saved key policy, so `<AWS_ACCOUNT_ID>` and `<ORGANIZATION_UUID>` must already be filled in. From the output he copies `KeyMetadata.Arn`. That ARN goes to whoever adds the key in Claude; on Claude Platform it is pasted into the **KMS key ARN** field.